**What timeout should my `scan_unavailable` polling loop use, and what happens when it expires?**

The limit is yours to set; 1 hour is an example. In the Plugins API, `scan_unavailable` is the `reason` on an `errored` content scan that could not run or whose result is unavailable at the moment, so the rechecking needs a stopping point.

At the limit, branch on the plugin's history. If no version of the plugin has ever had a `pass` or `warn` scan, get a new scan then. That means uploading the same files as a new version (for an organization-owned plugin in a `manual` marketplace) or using a retry in claude.ai, if one is offered. If some version has read `pass` or `warn`, try again later.